A second-year chemistry student is stuck on a problem set. Being handed the solution would finish tonight's homework, but he has to solve similar problems alone in the exam.

Claude's learning mode is the feature that fits this need. According to Anthropic's higher education page, learning mode works like a good tutor: it asks questions that help users find the answers themselves. Because the student does the finding, Anthropic says the result for students is that they develop transferable skills.

His professor could use the same mode for a different purpose. For faculty, Anthropic says, it means a thinking partner who can hold the thread of a long research conversation.